**A call came back as `"ask"`. How do I find out whether my own policy paused it or the server did?**

Look at `evaluation.type` on the tool-use event. In Claude Managed Agents (beta), the `evaluation` object names the resolved permission policy that produced the outcome. `{"type": "always_ask"}` accompanies a top-level `evaluated_permission` of `"ask"` and means the policy held the call for your approval. `{"type": "always_allow"}` accompanies `"allow"`.

If the type is `"auto"`, the server made the decision, and the object carries a nested `evaluated_permission` whose `type` matches the event's top-level outcome, so either field gives you the result. A call paused under `auto` has this `evaluation`:

```json
{"type": "auto", "evaluated_permission": {"type": "ask", "reason_code": "indeterminate"}}
```